**Q: Need a working Python request that gives Claude one tool. What do the arguments look like?**

With the Anthropic Python SDK, call `client.messages.create` with the model, a token limit, the tool list, a `tool_choice` and the messages:

```python
import anthropic

client = anthropic.Anthropic()

tools = [{
    "name": "create_calendar_event",
    "description": "Create a calendar event with attendees and optional recurrence.",
    "input_schema": {
        "type": "object",
        "properties": {
            "title": {"type": "string"},
            "start": {"type": "string", "format": "date-time"},
            "end": {"type": "string", "format": "date-time"},
        },
        "required": ["title", "start", "end"],
    },
}]

response = client.messages.create(
    model="claude-opus-5-6",
    max_tokens=1024,
    tools=tools,
    tool_choice={"type": "auto", "disable_parallel_tool_use": True},
    messages=[{"role": "user", "content": "Schedule a 30-minute sync on Monday, March 30, 2026 at 10am."}],
)
```

The `tools` argument carries the definition, whose `input_schema` is JSON Schema for the tool's arguments. Note that `disable_parallel_tool_use` goes inside the `tool_choice` dict, next to `"type": "auto"`. If Claude decides to call the tool, `response.stop_reason` is `"tool_use"` and `response.content` includes a `tool_use` block.